**Mid-conversation system messages depend on both platform and model**

A mid-conversation system message is a `role: "system"` entry in `messages` that Claude treats as coming from the operator. Support is limited to certain platforms and certain Claude models. On a platform that accepts these messages, every model with preserved thinking is among the accepting models. Those are the models where changing the system prompt, tools or an earlier message can invalidate later thinking. Switching to a model outside the accepting list means system messages are no longer an option.